# Briefing: what the Receipts plugin reads and what it sends

Receipts is Anthropic's plugin that produces a personal Claude Code impact report. Its README describes its handling of data as follows.

**Where the reading happens.** Everything is read locally, through file I/O and read-only `git`, with no network calls. The input is the user's own session history, which is already on disk at `~/.claude/projects/**/*.jsonl`.

**Which git operations run.** The session history mentions directories, and Receipts needs to know which of them are git repos. It runs `git rev-parse` in each directory to find out. In those that turn out to be repos, it reads `user.email` and runs `git log`.

**What reaches the model.** Only a small summary is passed on:

| Reaches the model | Does not reach the model |
|---|---|
| The user's name from `git config` | Code |
| Aggregate counts | Conversation content |
| Project names | Tool or MCP server names |
| | The user's email |

Because tool and MCP server names are withheld, the list of services the user has connected never leaves the machine. The email serves one local purpose, matching commit authorship, and is never sent.

**What to check before sharing.** Project names appear verbatim in the finished report. For that reason the receipts skill reads them back to the user before the report is sent anywhere, and `/receipts for <project>` scopes the report down.